**`APIStatusError` error type and `stop_details`**

`APIStatusError` in the Anthropic Python SDK's client received an error type field in version 0.87.0, released on 2026-03-31. The next day, 2026-04-01, version 0.88.0 added structured `stop_details` to message responses. The two additions sit in different places: the error type field belongs to the `APIStatusError` class, and `stop_details` belongs to the message responses that the API returns.